To compare Claude models fairly for a board game rules explainer, a developer runs identical prompts through each and sets nothing else. She assumes they are all working equally hard, which isn't guaranteed. When a request carries no effort setting, the Claude API applies the model's default level, and defaults differ by model.

Claude has five effort levels: `low`, `medium`, `high`, `xhigh` and `max`. In Claude for Foundation Models, the Swift package in beta for the OS 27 betas, every `ClaudeModel` declares which of the five its model takes. Some models take none at all. For an even comparison she can pin a level with `fixedEffort:`, as in this Claude Opus 5.5 example:

```swift
ClaudeLanguageModel(name: .opus5_5, auth: auth, fixedEffort: .xhigh)
```

The pinned level has to be accepted by each model she tests, so a model without effort support can't be matched this way.